Distinct exception types let calling code tell an untrusted callback from a failed approval or a failed exchange in Linked billing (beta, Claude Platform OAuth). This Python excerpt uses `ValueError` when `state` (compared through `secrets.compare_digest`) or `iss` is wrong, `PermissionError` when the callback carries `error`, and `RuntimeError` when the token endpoint's response isn't successful:

```python
def handle_callback(params: dict[str, str], state: str, code_verifier: str) -> dict:
    if not secrets.compare_digest(params.get("state", "").encode(), state.encode()):
        raise ValueError("state does not match")
    if params.get("iss") != "https://identity.anthropic.com/users":
        raise ValueError("iss does not match")
    if "error" in params:
        raise PermissionError(params["error"])
    # response = POST to https://auth.claude.com/v1/oauth/token (omitted)
    if not response.is_success:
        raise RuntimeError(f"Exchange failed: {response.status_code} {response.text}")
    return response.json()
```

With nothing raised, `handle_callback` hands back `connection_id` plus the OAuth tokens.